# Decision guide: starting and registering runners behind the self-hosted Agent Proxy

In a self-hosted Claude Code setup, a runner is the pod, VM, or container that registers with Anthropic, takes a session, and checks out its repository. The way you start runners decides which secrets they hold and what the Agent Proxy handles.

**Should you run an orchestrator?** You don't have to, but it's recommended. The orchestrator starts a runner for each session that's queued with no runner available, and it holds the environment secret, the credential that registers runners.

**Where should runners start?** To keep the environment secret off them, start each runner on a different host from the orchestrator.

**Which secret does a runner begin with?** An on-demand runner has the single-use secret that its `spawn-runner` hook receives. Otherwise the starting secret is the environment secret. Whichever it is, the token redemption call that the proxy makes to Anthropic carries that secret when the runner registers. Redemption calls can also carry a request's unredacted path, without the query string.

**What reaches the proxy from a runner?** The session's requests do, Anthropic API calls included. A runner without Anthropic-managed git sends its HTTPS clones that way too. By default, registration and polling also pass through the proxy.

**What changes if a runner registers directly?** Normally the proxy decrypts API calls to Anthropic, such as model calls, claude.ai connector calls, and the transcript. On some routes, including model calls, it redeems the session's token for an Anthropic token that the API accepts directly. A runner that registers directly is one case where a session's tokens also work without the proxy, and for such a session the proxy can let the connection pass without decrypting it.